**Making the first Claude Code launch open the Cloud gateway screen**

An agency rolling out Claude Code on Claude for Government (early access) wants a new user's very first run to land on the **Cloud gateway** sign-in screen. Timing decides this: the configuration has to be on the device ahead of that initial start. Administrators should rely on their device management system for delivery when they can, and pick a single location per device, for example either a system file or a machine-level policy. The configuration being delivered is Claude Code's managed settings.